**Q: I assumed the MCP SDK Working Group dictates how every official SDK handles errors and deprecations. Is its design guidance binding?**

It is advisory. The MCP SDK Working Group recommends common patterns across the official Model Context Protocol SDKs in five areas: API surface, versioning, deprecation, error handling, and extension packaging. The aim is for the SDKs to remain recognisably similar from one language to another while each stays idiomatic.

The group adopts this cross-SDK design guidance by working group consensus, but the consensus produces a recommendation to per-SDK maintainers and does not bind them. The maintainers of an individual SDK keep autonomous authority over that SDK's API design and versioning.